# Version checklist for Claude Code self-hosted runner features

Some flags of the self-hosted runner, the process that executes Claude Code cloud sessions on your hosts, depend on the installed version. Self-hosted environments are in public beta on Team and Enterprise plans. Running `claude self-hosted-runner --help` prints the authoritative flag list for your installation.

- **v2.1.260 or later, gentler lifetime limit.** A session that reaches `--kill-session-after-min`, the wall-clock safety limit, is released and can resume on its user's next message. Termination happens only if the session remains on the runner at the end of the `SELF_HOSTED_RUNNER_MAX_LIFETIME_GRACE_MS` grace window. Earlier versions terminated the session at the limit.
- **v2.1.271 or later, snapshot location.** `--host-config-snapshot <mode>` (`SELF_HOSTED_RUNNER_HOST_CONFIG_SNAPSHOT`) picks `disk`, the default, or `memory` for the startup snapshot of the host config directory that seeds each session.
- **v2.1.311 or later, holding idle sessions.** `--hold-idle-file <path>` (`SELF_HOSTED_RUNNER_HOLD_IDLE_FILE`), unset by default, names a file that your host keeps changing so that an idle session stays on the runner. `--max-hold-min` still caps how long the hold lasts.
- **v2.1.327 or later, nested model calls.** `--nested-model-access [bool]` (`SELF_HOSTED_RUNNER_NESTED_MODEL_ACCESS`) is off by default. Turned on, it lets commands in a session run `claude -p` and call the model as the session's owner. The calls can bill usage credits without asking and don't appear in the session's record. Run people's sessions as separate Unix users to keep their access apart, and set the required `--nested-model-allow` list.
- **v2.1.341 or later, loopback-only health listener.** `--health-host 127.0.0.1` serves `/healthz` and `/metrics` on `127.0.0.1` only, instead of on every network interface. No environment variable corresponds to it.